Ravi, an engineering manager, wants a chart of how many Claude Code tool calls ran while edits were auto-accepted and how many ran during planning. His workaround is to replay every mode switch in order and infer the mode for each call.

The OpenTelemetry event he replays, `claude_code.permission_mode_changed`, is logged only for some permission mode changes. Examples are `Shift+Tab` cycling, an SDK `setPermissionMode()` call, approving a plan in the terminal, and leaving auto mode because it's no longer available.

To group tool calls by the mode each was checked in, Ravi should use the `permission_mode` attribute on the Tool decision (`tool_decision`) event. It requires Claude Code v2.1.301 or later and holds values such as `"acceptEdits"` and `"plan"`. Manual mode appears as `"default"`, and a subagent call reports the subagent's mode rather than the session's.